**Q: My understanding is that AbbVie already uses Claude for specific things but is still looking into a company-wide expansion. Is that accurate?**

Yes, that matches AbbVie's testimonial on Anthropic's Claude for Life Science Teams page. AbbVie named two current roles for Claude. It powers AbbVie's Intelligent Medical Insights, which serves healthcare professionals, and it anchors the agentic AI ecosystem behind what AbbVie called a rapidly growing set of use cases. The wider rollout was described as exploratory: "With Claude Enterprise, we are now exploring ways to scale that foundation across all of AbbVie." The company linked that effort to accelerating its mission of delivering innovative medicines to patients around the world.